**Q: What should I tell members of our HIPAA organization to install or switch on before Claude Science can run code on their laptops?**

Ask them to update the Claude desktop app to version 19.39161 or later and turn on **Let Claude Science run code on this computer**. Code then runs in a virtual machine on their Mac or Windows PC, provided an Owner has turned on **Members' computers**.

If you limit SSH by role, they need version 20.35637.0 or later once it's available, because earlier versions stopped applying that limit when the standalone Claude Science app closed. You can leave **SSH** off until they update. Also tell them to keep protected health information out, since Claude Science isn't HIPAA eligible.